Data handling is an illustrative discussion topic of the MCP Financial Services Interest Group (FSIG). It examines what information a client needs when a Model Context Protocol (MCP) tool result contains data subject to usage or redistribution restrictions. The group's example question reads: when a result combines licensed market data with a public filing, can the client tell which data the restriction applies to?